HIPAA readiness, when enabled on a Claude API organization, rules out organization webhooks, the beta feature that sends events about the organization to a registered URL. Access depends on an ordered list of cases in which the first case that fits applies, and HIPAA readiness comes first on that list. The later case, which gives webhooks to organizations that can use customer-managed encryption keys, is therefore never reached by an organization with HIPAA readiness enabled.